Investment Thesis is part V of the investment committee memo format in the ic-memo skill from Anthropic's anthropics/financial-services repository, and it is 1 page long. It explains why the investment is attractive, in 3-5 pillars. It then lists the value creation levers, which the skill names as organic growth, margin expansion, M&A and multiple expansion, and it sets out the 100-day priorities.